**Question: I have a file ID for a PDF stored with Claude. Do I paste the ID into my prompt text, or does it go somewhere else in the request?**

It goes in a content block of its own. For a PDF or text document uploaded through the Claude Files API, add a `document` block with a `file` source to the user message, beside the `text` block that holds your question. In Python (SDK 0.124.0 or later):

```python
import anthropic
from pathlib import Path

client = anthropic.Anthropic()
uploaded = client.files.upload(file=Path("lease.pdf"))

response = client.messages.create(
    model="claude-opus-5-6",
    max_tokens=16000,
    messages=[{
        "role": "user",
        "content": [
            {"type": "text", "text": "When does this lease end?"},
            {"type": "document", "source": {"type": "file", "file_id": uploaded.id}},
        ],
    }],
)
for block in response.content:
    if block.type == "text":
        print(block.text)
```

The loop prints the answer from the `response.content` blocks whose `type` is `"text"`. A request that references an expired file fails.